Kwame builds tutoring agents for a language school and wants a separate place for each course's accumulated notes. His Python setup script has to make these containers, fetch one by ID, edit one and show them all.

The fit in the Anthropic Python SDK is the memory store, the beta resource under which memories are nested. Its methods are on `client.beta.memory_stores`:

```python
stores = client.beta.memory_stores
store = stores.create(**params)
store = stores.retrieve(memory_store_id)
store = stores.update(memory_store_id, **params)
page = stores.list(**params)
```

`create` sends POST /v1/memory_stores. `retrieve` sends GET /v1/memory_stores/{memory_store_id}, and `update` sends POST to that same path. All three return a `BetaManagedAgentsMemoryStore`. `list` sends GET /v1/memory_stores and returns `SyncPageCursor[BetaManagedAgentsMemoryStore]`, which covers his overview of courses.